# Choosing the region where a Claude batch request runs

The geographic region for inference processing in a Claude Message Batch comes from the workspace setting `default_inference_geo` unless a request names a region itself. Because the choice is one of the Messages API creation parameters, each request in the batch can make it individually. The optional field that names the region is `inference_geo`, placed in the request's `params` object.